**Applying a complex rulebook the same way every time**

Complicated moderation guidelines must be read and enforced evenly, or some posts end up judged differently from others. Biased or inconsistent outcomes of that kind can weaken users' trust in an application. When fair, even treatment of content is a requirement, Claude is a suitable moderator: its reasoning lets it interpret intricate policies and apply them uniformly, which lowers the chance of such outcomes.